Who named a file in a Claude Managed Agents (beta) session? Either the agent or the party that uploaded it, and that is the reason the name does not become a local path. A Go program using the Anthropic Go SDK still shows the name, quoted with `%q` next to the ID, so a reader can match the two. For the path itself it joins a per-session folder, `session_files/<session ID>`, with `f.ID`.

```go
path := filepath.Join("session_files", session.ID, f.ID) // folder created beforehand
if err := os.WriteFile(path, data, 0o644); err != nil {
    panic(err)
}
fmt.Printf("%s %q\n", f.ID, f.Filename)
```